# Matching an administrator's question to a part of the Claude Tag API

Claude Tag lets people mention Claude in a Slack channel and get an answer in the thread. The Claude Tag API, in beta for Claude Enterprise organizations, divides its administration into several areas, and each one answers a different question.

*How should Claude behave here?* This is a matter of settings, which the API changes on a channel or on a workspace. Setting up a channel, removing one and working with Enterprise Grid are governed by channel and workspace rules.

*What is actually in effect?* Auditing answers this by showing the settings that apply and the origin of each. The answer cannot be guessed from one general rule, because each setting carries its own values, limits and inheritance rule. A channel can turn Claude on while its workspace keeps Claude off, whereas channel instructions add to workspace instructions.

*Which tools can Claude reach?* A Claude Tag Bundle is a named set of access to the organization's tools, attached to a channel or workspace. When the API refuses a change to a Bundle, the explanation lies in the Bundle rules and limits, which also determine what it accepts.

*Which services and sites are involved?* Credentials and domains have separate endpoints. Credentials are divided into types and subject to limits. Domains, which can be allowed or blocked, are described with match fields and have limits of their own.

*Was something changed?* Making a Claude Tag change records an event in the Activity Feed.